**Q: After sign-off, is the agent project finished?**

It is not, according to the five-phase, 13-step agent playbook from Anthropic's forward deployed engineering (FDE) team. Sign-off closes Phase 4 (Go live), and a final phase follows. Phase 5, called Sustain, is about rolling out the signed-off agent and keeping it working. It has two steps: step 12, Plan the rollout, and step 13, Maintain the agent. Phase 5 differs from Phases 1 to 4 because it does not end until the agent is retired.